**Q: I'm new to Claude. There seem to be several ways to get it to look things up or work through a problem. What are they, and do I have to pick just one?**

Claude has three capabilities for finding information and solving problems: web search, extended thinking, and research. Each suits a different need. Web search handles straightforward factual questions. Extended thinking handles complex reasoning that doesn't depend on recent information from the web. Research gathers information from many sources, on the web and in your integrations, and turns it into an in-depth report.

You don't always have to choose one. Extended thinking and research can be used together, so Claude plans its approach carefully and then carries out the comprehensive information gathering.